A coordinated campaign or an editorial rollout can call for a single approved message to appear across five channels: sales, in-app, social, email and website. Producing those variants so that they stay consistent with one another, while structure and tone suit each channel, is the job listed for the brand-voice-channel-adaptation skill, part of the Claude marketplace plugin Brand Tone Skills - Automations.app.